**Open Verification Portal** is a button on the Claude Console's Programs page (https://platform.claude.com/settings/programs) that serves as the second route to the Enterprise Frontier Safeguards (EFS) terms. The first route, for this beta on Claude Platform on AWS, is **Accept terms** on the page's **Enterprise Frontier Safeguards** card. Use the portal button when **Accept terms** isn't shown there, and then click **Accept terms** inside the Verification Portal. The portal can ask you to confirm the program requirements before you accept.